A task description for Claude Managed Agents answers two questions: what should the agent do, and what kicks it off? The trigger can be a person, an event or a schedule. In the onboarding flow the user gives this description in full before anything is configured. The agent config (tools, skills, model and system prompt) is then drafted from it and shown as a proposal, with at most one batched follow-up for true gaps.